**Pairing session: attaching a Helm release to a tunnel that already exists**

*Two engineers are deploying MCP tunnels on Claude Platform to Kubernetes. Their team was granted research preview access after applying at claude.com/form/mcp-tunnels.*

**Noor:** I created a tunnel in the Claude Console yesterday. Can Anthropic's Helm chart use it, or does it insist on making its own?

**Tomas:** Either works. The chart installs the tunnel stack as one Deployment and attaches it to a tunnel. We're on programmatic access, where the setup component authenticates through Workload Identity Federation, so `tunnel.id` decides which.

**Noor:** It's `""` right now.

**Tomas:** Left empty, the setup hook creates a new tunnel during install. To use yours, paste its ID:

```yaml
tunnel:
  id: "tnl_..."
```

**Noor:** Done. My tunnel isn't in the organization's default workspace, though.

**Tomas:** Then add the federation rule's service account to that workspace, because the Tunnels API checks its memberships. Set `api.wif.workspaceId` to the `wrkspc_...` ID as well.

**Noor:** I'm filling in the rule now. The Console form suggests `https://api.anthropic.com` for the audience.

**Tomas:** Careful there. The chart's default audience is `api.anthropic.com`, with no `https://`. If the rule and the chart differ by a single byte, authentication fails.

**Noor:** Which side should change?

**Tomas:** Pick one. Type `api.anthropic.com` into the rule, or keep the Console's suggestion and set `api.wif.audience` to `https://api.anthropic.com` in `values.yaml`.

**Noor:** I'll enter `api.anthropic.com` in the rule and leave the chart default as it is.